While reading the Claude API reference, the developer of a pub-quiz hosting bot comes across something called the "conversation check." Her bot runs on Claude Sonnet 5.6, she already knows about the prefix check on thinking blocks, and she wonders whether there is a second rule to satisfy.

There is only one. "Conversation check" is the API reference's name for the prefix check, which compares what precedes a thinking block (`system`, `tools`, and every earlier message) with what preceded it when Claude produced the block.

The 400 error uses the same vocabulary: it says a failing block `is bound to a different conversation`. When her bot logs that text, a block failed the prefix check. She should look for a changed system prompt, tool, or earlier message, or for a thinking block that was moved or left out between others.